When Claude API access stops partway through August 2026 and is due to return on 2026-09-01 at 00:00 UTC, the timing matches a pause that ends as the next month begins. There are two ways out: wait for that moment, or request a higher limit earlier, since a move to a higher usage tier brings access back. The cause of such a pause is reaching the tier's monthly spend cap.